Hiro, a DevOps contractor, was asked to work out how a client's deployment bot is authorized in their Claude organization. He fetched the bot's record and expected that record to be the place where its access is defined.

That expectation doesn't match how the Claude API models these bots. The bot is a service account, and a service account is a pure identity: a name plus an organization. Authorization lives on whatever references the service account, namely federation rules (the rules of workload identity federation).

So the record returned by Get Service Account, `GET /v1/organizations/service_accounts/{service_account_id}`, tells Hiro which identity he is dealing with. To answer his client's question about authorization, he has to examine the federation rules that reference that service account. Fetching the record takes an OAuth access token with the `org:admin` scope, not an Admin API key.